Onboarding and offboarding scripts for a Claude Console organization change who has access, so the Admin API classes their core requests as sensitive actions and expects a short-lived `org:admin` access token by default. A script holding only an API key gets a 403 unless an admin has turned on the exception for API keys. A new hire is invited with `POST /v1/organizations/invites`, a member's role is changed with `POST /v1/organizations/users/{user_id}`, and a departing member is removed with `DELETE /v1/organizations/users/{user_id}`.